The zoom-cobrowse-sdk skill, included in the partner-built Zoom plugin in anthropics/knowledge-work-plugins, names three count-limit errors and one duplicate-user error among the Zoom Cobrowse SDK's session errors. SESSION_COUNT_LIMIT is code 1004, SESSION_CUSTOMER_COUNT_LIMIT is code 1012 and SESSION_AGENT_COUNT_LIMIT is code 1013. SESSION_DUPLICATE_USER has the code 1015. Customer and agent are the two roles in a Cobrowse session.